The read-only `source` attribute of the `anthropic_skill` data source, in the public beta Anthropic Terraform provider, is a nested object. Its `type` String says where the Skill comes from and takes one of four values:

- `"custom"`: authored by the platform user and private to their workspace
- `"anthropic"`: published by Anthropic, shared and read-only
- `"anthropic_example"`: an Anthropic-published sample Skill
- `"plugin"`: resolved from an installed plugin

```hcl
output "skill_source" {
  value = data.anthropic_skill.example.source.type
}
```